**Q: Beginner question. People warn me about "overfitting the prompt" when tuning a Claude app on an eval. What does that look like in practice?**

The fastest route is pasting specific nouns or phrases from your train cases (the ones whose transcripts get read while iterating) into the prompt. The train score rises, and the held-out cases, which are kept unread to check generalization, gain nothing.

Describe the failure's behavior and leave its content out. Suppose several failing train cases happen to involve bicycle returns, and in each one the reply skips a required confirmation step. The bicycles are content. Skipping confirmation is the behavior, so the change should state when to confirm. Give any analyzer subagent the same steer: generalize, don't memorize.